A CI job that provisions Workload Identity Federation (WIF) for Claude Platform through the Admin API can handle only part of an organization's federation rules. Rules granting `org:admin`, `workspace:manage_tunnels` or any similar scope outside the permitted pair are set up and edited by way of the Claude Console. What decides the matter is the rule's `oauth_scope` field: OAuth callers may create or modify a rule when that field is `workspace:developer` or `workspace:inference`, and not otherwise.